**Kubernetes objects for Claude apps gateway on EKS**

Claude apps gateway, the private endpoint that developers' Claude Code sessions sign in to, is deployed on Amazon EKS as a standard Kubernetes Deployment plus a Service and an Ingress. The AWS example calls for these settings:

- `serviceAccountName: gateway`, the service account annotated with the IAM role for Amazon Bedrock
- `gateway.yaml`, the gateway's configuration file, mounted from a ConfigMap
- the secrets mounted at `/secrets`
- the readiness probe pointed at `GET /readyz`

The example is meant for customer-managed infrastructure and is not a supported production deployment.